An engineer at a game studio is planning a script that controls which add-ons Claude uses in the art team's Slack channels. Before writing it, she needs to know whether her company can use the interface at all and how stable it is.

The interface is the Claude Tag API, which covers managing the plugins of a Claude Tag Bundle. A Bundle gives Claude tools in the Slack channels and workspaces it is attached to, and it can load plugins into Claude's sessions. Three conditions shape her plan:

- Access is limited to Claude Enterprise organizations, so the studio has to be one.
- The feature has beta status.
- Its beta header is `experimental-claude-tag-2026-10-21`.

In the Python SDK, the calls sit under the beta namespace, at `client.beta.organization.claude_tag.bundles.plugins`, with `retrieve` for reading the list and `update` for replacing it.